Who operates the service is the dividing line between the two ways of using Claude on Google Cloud. In one, Google is the operator: the offering sits within Google Cloud's Agent Platform, defines its own feature set, request format and endpoints, and is called through `AnthropicVertex`. That is Vertex AI, where Claude is now labeled "Claude Models on Google Cloud (Google managed)". In the other, Anthropic operates the Claude API, under the name Claude Models on Google Cloud (Anthropic managed). They are distinct products.